Supermarket staff photograph shelves, and an audit app outlines each empty slot using positions that Claude returns. A helper function converts those positions back to the original photo's scale, with 1,568 hard-coded from the app's days on Claude Sonnet 4.5. Now on Claude Sonnet 5.6, the outlines drift onto neighboring products while the logs stay clean.

The hard-coded number is out of date. Claude Sonnet 5.6's limits for each image are 2,576 pixels on the long edge and 4,784 visual tokens. Claude Sonnet 4.6, Sonnet 4.5, Sonnet 4 and Haiku 4.5 had limits of 1,568 pixels and 1,568 visual tokens.

Any code that rescales point or bounding-box coordinates for Claude Sonnet 5.6 must use the higher limits. The lower ones can give wrong coordinates with no error, so update both values in the helper.